**Manual permission setting in Claude Science**

**Manual** is a value of the permission setting, the control in the Claude Science message box that sets how independently Claude works. With Manual selected, Claude asks you before two kinds of action: using a new tool and opening a new site. Its counterpart is Auto, under which Claude keeps going without asking about each step and automated safety checks run before most actions. Claude Science adds plugins and interactive viewers to Claude.